Error messages from the Anthropic Terraform provider (beta) pass along what the API returned. For each API error, the provider reports the message, the error's type, the endpoint, and the request ID. Problems are reported by opening an issue in the provider's GitHub repository at https://github.com/anthropics/terraform-provider-anthropic/issues, and the issue should include that request ID.